**Setting up Xvfb for Claude to drive a web app. Quick checklist for display and screenshots?**

For web applications, give the computer use tool a display of 1280x800 or 1366x768. If the work is general desktop tasks instead, use 1024x768 or 1280x720. Avoid going above 1920x1080, which risks performance issues, and if you do use a higher resolution, make sure the coordinates are scaled accurately between the screenshot and the screen.

For the screenshots your application returns to the Claude API:

- Encode them as base64 PNG or JPEG.
- Consider compressing large ones to improve performance.
- Include relevant metadata, such as a timestamp or the display state.